Tags can be assigned to Zoom Rooms using a location ID instead of a room ID. The Zoom Rooms API does this with a `PATCH` request relative to `https://api.zoom.us/v2`:

```
PATCH /rooms/locations/{locationId}/tags
```

The per-room counterpart is `PATCH /rooms/{roomId}/tags`. In the `rooms.md` endpoint inventory of the Zoom plugin for Claude, the location-based call has the operation ID `AssignTagsToZoomRoomsByLocationID`.